**When the general thinking reference is not the place to look**

A developer reads through the general thinking topics for the Claude API, such as configuration, blocks and tool use, while searching for budget rules. Those budget rules sit in a separate reference, next to rules on interleaving, on how turns are structured, on caching and on which Claude models are supported. All of them belong to a feature that Claude Platform documents on its own, named extended thinking.